**Is Claude Opus 4.8 actually worse at catching bugs? A colleague saw fewer known defects flagged after swapping it into our old review setup.**

The model's bug-finding is meaningfully better than that of prior models. In internal evals, Claude Opus 4.8 shows both higher recall (the share of real bugs it reports) and higher precision (the share of its reports that are real bugs).

Your colleague's result is still plausible. A code-review harness, meaning the prompts and pipeline around the model, might initially show lower recall with Claude Opus 4.8 if it was tuned for an earlier model. The likely explanation is a harness effect, not a capability regression. Look first at the review prompt: wording such as "be conservative" might be followed more faithfully now, so bugs the model found go unreported.